**Does the organization banner in Claude Desktop adjust its colors to the user's theme? And can it wrap onto two lines or be clickable?**

It doesn't adapt and it doesn't wrap, but it can be a link. In Claude Desktop on 3P, `banner` (since 1.7196.0) takes these fields:

- `text`: a single line, maximum 200 characters, truncated on overflow.
- `linkUrl`: an optional HTTPS URL that turns the text into a link.
- `backgroundColor` (default #F5F5F5) and `textColor` (default #000000): six-digit hex values (#RRGGBB), applied exactly as configured and not theme-adapted.

These fields are ignored unless `enabled` is true.

```json
{
  "banner": {
    "enabled": true,
    "text": "Read the getting-started guide",
    "linkUrl": "https://example.com/guide",
    "backgroundColor": "#F5F5F5",
    "textColor": "#000000"
  }
}
```